Lacking `sudo` rights can halt you partway through connecting your own compute, such as a lab machine, to Claude Science (beta). The terminal displays a line for this case; pass it to the machine's administrator to run, then repeat the **Add compute** command yourself. What that line installs is the tool that sandboxes Claude's code, called bubblewrap.